A smartwatch companion app for hikers has room for only a heading per step, so it calls `claude-opus-5-6` with thinking `display: "titles"`. The layout handles ordinary steps well, but now and then a full sentence and a blank line overflow the screen.

Under `"titles"`, a progress update block (a beta `thinking` block for Claude's note between tool calls) holds at most one thinking title, and it may be empty. The overflow is a different case. A response that stops on `max_tokens`, `model_context_window_exceeded` or `stop_sequence` shortly after a tool call or result can end in a stand-in update, and with `"titles"` its text has a trailing newline:

```json
"This part of the response was interrupted before it finished.\n"
```

The app can test for that string, newline included, and draw a compact icon instead. No stand-in block appears when Resumable Messages is turned on.